Repeat infringers, opponents known to be willing to fight and matters where the clock is running are offered as cases where a practice might simply file. Individuals, small commercial users and sympathetic counterparties are offered as possible recipients of a soft letter first. The user is also asked to describe, in their own words, what pattern triggers a cease-and-desist letter. These are the three follow-ups that come after a user picks Aggressive, Measured or Conservative in Part 4 of the cold-start interview of the ip-legal plugin in anthropics/claude-for-legal.